**Runbook: gathering evidence about a faulty Claude API response (Python)**

Follow these steps when a service built on the Anthropic Python SDK gets a response that should be reported to Anthropic.

**Step 1. Record the request ID.** The API sends a `request-id` header, and the SDK copies it into `_request_id` on every response object. That `req_`-prefixed string is what to log for a failure report. The underscore is misleading: the property is public and meant for application use.

**Step 2. Capture the message.** The response is a Pydantic model, and `to_json()` serializes it as JSON.

```python
message = client.messages.create(
    model="claude-opus-5-6",
    max_tokens=1024,
    messages=[{"role": "user", "content": "Hello"}],
)
print(message._request_id)
print(message.to_json())
```

**Step 3. Switch to a raw response if headers matter.** When the investigation calls for raw headers or other response metadata, route the call through `.with_raw_response`. Pass `model`, `max_tokens` and `messages` as before, and read `headers` on the result.

```python
raw = client.messages.with_raw_response.create(
    model="claude-opus-5-6",
    max_tokens=1024,
    messages=[{"role": "user", "content": "Hello"}],
)
print(raw.headers.get("request-id"))
message = raw.parse()
print(message.to_json())
```

**Step 4. Parse before using the result.** `raw` is not yet the message. Calling `raw.parse()` produces the `Message` object that a plain `messages.create()` call would have handed back.

**Check before filing.** The log should contain the ID from one of its two routes: `message._request_id` after an ordinary call, or `raw.headers.get("request-id")` after a raw one.